# How to Keep a Custom Tool Call Open in the Claude Messages API

A `tool_result` block is how an application answers a `tool_use` from Claude in a `POST /v1/messages` request. Its optional `status` field states where the tool call stands after that result, and the value `"running"` leaves the call open so that later `user` messages can deliver more results for it.

**1. Check that the call qualifies.** `"running"` works only when the tool is a custom tool defined in the request, and only when the model called it directly. A call made from code execution does not qualify.

**2. Declare the wait tool.** A request that uses `"running"` must declare the `wait_20261101` tool.

**3. Send an interim result.**

```json
{"type": "tool_result", "tool_use_id": "call_build_1",
 "status": "running", "content": "Compiled 40 of 120 modules."}
```

**4. End the call in a later `user` message.** Either `"completed"` or `"failed"` closes it:

```json
{"type": "tool_result", "tool_use_id": "call_build_1",
 "status": "completed", "content": "Build finished."}
```

If the build breaks, send `"status": "failed"`, which has the same meaning as `is_error: true`.

**5. Use one outcome field per block.** A `tool_result` cannot carry both `status` and `is_error`, so a block that sets `"status": "failed"` leaves `is_error` out.

A result that omits `status` always ends the call. The outcome is `failed` when `is_error` is true and `completed` in every other case. A progress update sent without `status` therefore closes the call, and each interim result that should keep it open needs `"status": "running"`.